**The SDK caught up with our model. Worth removing `Model.of(...)`?**

*A while back we used `Model.of(...)` because the Anthropic Java SDK had no constant for the model we wanted. After upgrading, the constant exists. The code works, so is there any reason to touch it?*

Yes, switch to the constant. The well-typed constants in the Anthropic Java SDK, for example `Model.CLAUDE_OPUS_5`, give you two things: auto-complete and deprecation warnings. That is why they are the preferred form. The `of(...)` factory and the builder overloads that take a `String` exist primarily to set a field to an undocumented or not yet supported value while you wait for an SDK release that has it. Your original use was exactly that case, and the upgrade ended the wait.